Tomás works for a regional food bank and must explain why donations dipped last spring. He has donor survey results, three dense reports from partner charities and a page of his own notes, but no clear idea of where to start digging.

Research and analysis is one of the areas where Claude, Anthropic's AI assistant, excels. Tomás can first ask Claude to explore research angles, so that he has several possible lines of inquiry to weigh. He can then upload the partner reports and have Claude help him make sense of the complex information in them. With the survey data, Claude can run through the analysis and surface meaningful insights. Finally, he can ask Claude to compile the findings from all of these materials, which gives him one organized account to bring to his board.